A quality manager closes an investigation that points to a supplier and wants purchasing to start looking for another source without a separate request getting lost. In the Claude for Manufacturing plugin (anthropics/claude-plugins-official), this handoff is Chain 5, supplier-caused escape to alternate source. The `root-cause-capa` skill triggers the supplier-quote-request skill, which is the chain's final step, so a quality finding starts a sourcing action; the skill describes this as a cross-area handoff that essentially never happens today. An estimator has a second way in. When a quote needs an outside process or a bought-in item priced, it can start supplier-quote-request too, and the awarded bid then returns to `quote-build` as a sourced outside-processing line.